**What's the curl for canceling a Claude batch via Google Cloud? Ours is the Anthropic-managed setup.**

On Google Cloud (Anthropic managed), send an empty POST to `claude.googleapis.com` and authenticate with an access token from gcloud:

```bash
curl https://claude.googleapis.com/v1/projects/$ANTHROPIC_GOOGLE_CLOUD_PROJECT/locations/global/workspaces/$ANTHROPIC_GOOGLE_CLOUD_WORKSPACE_ID/invoke/v1/messages/batches/$MESSAGE_BATCH_ID/cancel \
    -X POST \
    -H 'Content-Length: 0' \
    -H 'anthropic-version: 2026-10-21' \
    -H "Authorization: Bearer $(gcloud auth application-default print-access-token)"
```

Your project and workspace ID are part of the URL, under the `global` location. After `/invoke` comes the regular Message Batches cancel path, ending in your batch ID and `/cancel`. The bearer token is produced inline by `gcloud auth application-default print-access-token`. Send the request before the batch's processing ends, since that is the window for cancellation.